**We have a working Messages API integration and no appetite for a rewrite. Would adopting Agent Skills push us onto a beta client or a different product?**

It would not. An Agent Skill bundles the instructions and files for one kind of task, such as Anthropic's pre-built `pptx`, `xlsx`, `pdf` and `docx` skills, and Claude loads it when it is relevant. On the Claude Messages API you keep calling `client.messages.create(...)` with no beta header. Each request gains two things: a `container` parameter whose `skills` list selects the skills, and the `code_execution_20260521` tool in `tools`, which runs them. This route is not Managed Agents, so `client.beta.agents`, `sessions` and `environments` never enter your code.